A handler that sorts Claude API webhook events (beta) by workspace has to allow for events that name no workspace. Events about user profiles, external keys and External Storage identify only the organization, through `organization_id`. Their types match `user_profile.*`, `external_key.*` and `external_storage.*`. Events about sessions, vaults, vault credentials and memory stores identify both the organization and the workspace. The field that the second group has and the first group lacks is `workspace_id`.